Volunteers at an animal shelter ask an assistant about feeding schedules. The developer's lookup function works, but the code grabs `response.content[0]` for Claude's tool request, and it isn't clear how to send the findings back for a cited reply.

In the Claude Messages API, the `tool_use` block is not always first in `response.content`, so the code should iterate to find it. The app then appends Claude's turn, adds a user message whose `tool_result` holds the list of `search_result` blocks (citable text, with citations enabled), and calls the API again. In the Anthropic Python SDK:

```python
tool_use = next((block for block in response.content if block.type == "tool_use"), None)
if tool_use is not None:
    results = search_knowledge_base(tool_use.input["query"])  # search_result blocks
    messages.append({"role": "assistant", "content": response.content})
    messages.append({
        "role": "user",
        "content": [ToolResultBlockParam(
            type="tool_result", tool_use_id=tool_use.id, content=results
        )],
    })
    final_response = client.messages.create(
        model="claude-opus-5", max_tokens=1024, messages=messages
    )
```

`ToolResultBlockParam` is imported from `anthropic.types`.